Each Global-MMLU percentage that Anthropic publishes for Claude is measured against the same model's English score on that multilingual benchmark. For example, the 99.2% shown for Claude Opus 5.6 in French means 99.2% of what Opus 5.6 scored in English. Since every model has its own baseline, the table is for comparing languages within one model and must not be used to rank models. Gaps below about 1 percentage point fall within measurement noise.